**Our self-hosted Claude Managed Agents stack has an override file, an egress file, and a project name that we chose ourselves. How do I tell Docker Compose about those during the upgrade?**

Export two variables in the terminal where you run Compose commands. When a stack uses extra Compose files, `COMPOSE_FILE` has to list every one of them, and that includes the base `docker-compose.yml` and any `docker-compose.override.yml`. For a stack with the base file and an egress file, it looks like this:

```bash
export COMPOSE_FILE=docker-compose.yml:docker-compose.egress.yml
```

Your stack also has an override file, so add `docker-compose.override.yml` to that list. The custom project name goes in the second variable: export it as `COMPOSE_PROJECT_NAME`. A stack without a custom project name doesn't need that one.